**My `ant beta:worker poll --on-work` script launches a fresh Node process per job. The item's already claimed, so how does that process serve it?**

Call `handleItem()` on the self-hosted worker from the Anthropic TypeScript SDK. It serves one work item that you already hold for a managed-agents session, doing what the full worker does per session: setting up the workdir and skills, running your tools and keeping the item alive. Inside that command, with `tools` defined as your tools, the call is:

```ts
await client.beta.environments.work.worker({ workdir: '/workspace', tools }).handleItem();
```

Called with no arguments, `handleItem()` reads four environment variables: `ANTHROPIC_WORK_ID`, `ANTHROPIC_ENVIRONMENT_ID`, `ANTHROPIC_SESSION_ID` and `ANTHROPIC_ENVIRONMENT_KEY`. You can also pass those values explicitly when you have the objects in hand.